Explaining the same architectural decisions, testing requirements and code style preferences to an AI coding agent each time a conversation begins is a burden that gets worse as a codebase grows, since complex module relationships, domain-specific patterns and team conventions don't surface easily. Anthropic's guide of November 25, 2025 names this as the problem solved in Claude Code by giving Claude persistent project context through a CLAUDE.md file.